# Will uploading the same files help? A comparison for plugin content scans

Re-uploading is a tempting response to a blocked plugin version, since the Claude Platform Plugins API has no request for a new scan. Whether it does any good depends on what the version's `content_scan` object says. In that object, `status` gives the state of the scan, and for an `errored` scan `reason` says why it errored.

| What the scan reads | Send the same files again? | Next move | When to contact support |
| --- | --- | --- | --- |
| `processing` | No | Check again later, against your own time limit, such as 15 minutes | Still `processing` after you have reached the limit several times |
| `completed` with `unknown` | A new version is called for | Store a new version | It also reads `unknown` and you have nothing to change in the files |
| `errored` with `scan_invalid_archive` | No, another scan does not help | Fix the archive, then store a new version | See the rule below |

The third row differs from the others because the scan never examined what the files say. It refused the version's archive or could not process it, so the problem lies in the archive. One known cause is a pair of file paths that differ only in letter case, such as `Read.md` and `read.md`, and renaming one of them resolves it. Very repetitive content is another.

One rule caps retries for errored scans in general. When a new scan of the same files ends `errored` with the same `reason` as before, those files should not be uploaded again, and the case belongs with support.

The `reason` values here use underscores; a request that sends the `ce-plugins-2026-09-01` beta receives them with hyphens.